`cma-backup.agepub` is the public key that the backup command reads when it encrypts the database dump during an upgrade of self-hosted Claude Managed Agents. The command passes it to the `age` encryption tool as `-r "$(cat cma-backup.agepub)"`, so the file has to stay in your current directory. Its counterpart, the private key `cma-backup.agekey`, is handled differently: keep it somewhere separate from the backups. A backup can't be restored without that private key.